# Design Note: Why the MCP Skills Extension Has No Archive Format

**Context.** SEP-2640, the Skills Extension for the Model Context Protocol (MCP), was created on 2026-04-23 and is Final. It serves every file of an Agent Skill (a directory containing at least a `SKILL.md`) as its own MCP resource. Its "Deferred Features" appendix lists ideas that existed in earlier revisions and were cut before review ended. Nothing in that appendix belongs to the extension. Each entry preserves the objections that removed it, so that anyone proposing the feature again begins from them.

**Removed feature.** An earlier revision allowed a skill entry to advertise pre-packed archives of the whole skill directory, as gzip-compressed tar or ZIP, next to the skill's `uri`. The Core Maintainers took archives out during review for two reasons.

**Reason 1: security.** Extracting an archive from a remote server safely requires defenses against:

- decompression bombs
- path traversal
- links that resolve outside the skill directory
- case- and Unicode-normalization collisions that silently overwrite `SKILL.md`
- setuid and setgid bits
- non-regular file entries such as device nodes

Each host would need every item right, and a single mistake would leave it exploitable by any server it connects to. The maintainers judged this disproportionate to the benefit, because individually addressable resources present no comparable surface.

**Reason 2: compatibility.** Archives were a second encoding of content that the protocol could already express. To be sure of reading any skill, a host would have had to support both forms, and a host with only individual-file reads could not have opened an archive-only skill. With one retrieval form, any conforming host can read any conforming skill.